A hotel group's concierge bot was tuned on Claude Sonnet 4.6, and its staff-scheduling helper on Claude Opus 4.7. Both accumulate long threads that the developers want summarized at the end of each day, without retuning prompts for other models. The open question is where to host them.

On-demand compaction covers the summarizing. It is a Messages API beta where the application sends `"compaction": {"type": "summarize"}` with the `compact-2026-09-04` header and continues from the signed summary block that comes back. Claude Opus 4.7, Claude Opus 4.6 and Claude Sonnet 4.6 support it on Claude Models on Google Cloud, whether Anthropic managed or Google managed, and on Microsoft Foundry (hosted on Anthropic).

None of those three models is listed for Microsoft Foundry (hosted on Azure). Choosing Azure hosting would mean switching to a listed model, for example Claude Sonnet 5 or Claude Opus 4.8.